A QA tester is comparing tool calls made from a chat window with the API requests they produce. She needs to know which call turns into which request.

In the TypeScript MCP server for Claude Managed Agents (`managed-agents/mcp-server-typescript` in anthropics/claude-quickstarts), eight of the nine tools map 1:1 to Managed Agents endpoints:

| Tool | Endpoint |
|---|---|
| `list_agents` / `get_agent` | `GET /v1/agents[/{id}]` |
| `create_session` | `POST /v1/sessions` |
| `send_message` / `interrupt` | `POST /v1/sessions/{id}/events` |
| `get_session` | `GET /v1/sessions/{id}` |
| `list_events` | `GET /v1/sessions/{id}/events` |
| `archive_session` | `POST /v1/sessions/{id}/archive` |

She should note that `send_message` and `interrupt` post to the same events path, while `list_events` reads that path with `GET`. The ninth tool, `wait_for_idle`, works differently: it streams `…/events/stream` until the session is idle.